An instrument file may say when a measurement was taken, when a run began and ended, and when the data was exported, and in the Allotrope Simple Model (ASM) these times do not share one location. The export time is a custom field in `data-system-document`. The run's boundaries are `analysis-sequence-start-time` and `analysis-sequence-end-time`, both in `analysis-sequence-document`. The moment of measurement is `measurement-time`, inside `measurement-document`. This placement comes from the field classification guide in the Bio-Research plugin's instrument-data-to-allotrope skill.